A QA engineer named Lindiwe is drafting test cases for a chat application that spawns local Model Context Protocol (MCP) servers. She wants one mock server for each way the app's opening check can turn out, and she is unsure how many mocks that takes.

In the stdio transport of MCP specification 2026-07-28, the opening check for a client supporting both modern (per-request-metadata) and legacy (`initialize` handshake) versions is the `server/discover` probe. It has three possible outcomes. A `DiscoverResult` means the server is modern. A recognized modern JSON-RPC error such as `UnsupportedProtocolVersionError` means the server is modern but does not support the requested version. Any other error, or no response within a reasonable timeout, means the server is legacy. Lindiwe builds a mock for each outcome, and splits the third into one that returns an error and one that stays silent.